Better follow-through, smarter check-ins and suggested tasks, and deeper integration across Claude products are the improvements that Anthropic names when it describes how one of its apps has changed since its research preview. That app, built for busy professionals and designed so that Claude comes to the user first as a proactive agent, is Claude Duet.